**Q: Claude Code disconnected with `could not reach the Remote Control server for about 30 minutes`. How do I get my phone connected again?**

Run this at the prompt of the interactive Claude Code session that disconnected:

```text
/remote-control
```

That message means the session's presence heartbeats were failing, and Claude Code dropped the Remote Control connection, which is the link that lets claude.ai/code and the Claude mobile app drive the session running on your machine. The message and this fix apply to interactive sessions. Running `/remote-control` reconnects the session, so you can go back to sending messages from your phone or browser.